**Where to find C++ guidance on Zoom breakout rooms for Windows**

A developer who needs to manage breakout rooms from C++ code using the Zoom Windows Meeting SDK can follow a worked example published on GitHub. Anthropic's `anthropics/knowledge-work-plugins` repository holds a partner-built Zoom plugin, a Claude plugin for planning, building and debugging Zoom integrations. Among the Windows examples of that plugin's meeting-sdk skill is the file `breakout-rooms.md`, titled "Breakout Rooms Example".